**Q: We do code review on our own tool, but the PR badge at the bottom of Claude Code links to github.com. Can I redirect it? Also, can I stop the startup screen from showing my folder path?**

A: Claude Code 2.1.119 added an option for each. The `prUrlTemplate` setting points the PR badge in the footer at a custom code-review URL in place of github.com. For the folder path, the `CLAUDE_CODE_HIDE_CWD` environment variable hides the working directory in the startup logo. Note that they are configured differently: `prUrlTemplate` is a setting, and `CLAUDE_CODE_HIDE_CWD` is an environment variable.